# Code review: `managedSettings` in a TypeScript Agent SDK tool

The pull request adds this value for the `managedSettings` option of an internal tool written with the TypeScript Claude Agent SDK. The tool runs on laptops whose owners sign in to a Claude apps gateway, the self-hosted service that sits between Claude Code and the model provider.

```json
{
  "allowedHttpHookUrls": ["https://hooks.internal.example.com/notify"],
  "httpHookAllowedEnvVars": [],
  "disableSkillShellExecution": true
}
```

**Line 2, change requested.** A populated `allowedHttpHookUrls` is dropped when it comes through `managedSettings`. The same would happen to a populated `httpHookAllowedEnvVars` or to a `hooks` key. Move this URL to the SDK's `settings` option. Only the empty form, `allowedHttpHookUrls: []`, applies here, and it blocks every HTTP hook whose URL no other settings source lists.

**Line 3, keep with a comment.** The empty list confines HTTP hook headers to environment variables named by another settings source. Both empty-list forms stop applying if the administrator defines `hooks` or enables a plugin.

**Line 4, approved.** Claude Code honors `disableSkillShellExecution: true` from this option.

**Dependency.** These keys need TypeScript Agent SDK v0.3.309 or later, or Claude Code v2.1.309 or later.

**Ask IT first.** Everything in this object counts as parent settings. Our laptops carry administrator-deployed managed settings, so Claude Code can ignore the object unless the administrator allows an embedding host to add policy.

**Runtime note.** An Agent SDK session that starts after the developer's gateway sign-in, and reads the same stored credentials, uses the gateway session and receives the gateway policy, as `claude -p` runs do. Credentials are stored per operating system account and `CLAUDE_CONFIG_DIR` directory, so check which account and directory the tool runs with.